**We use Claude through AWS. Where do I create a Compliance Access Key?**

*A colleague on the Google Cloud side has the same question. We both want to read the Activity Feed.*

Neither of you creates one. Organizations on Claude Platform on AWS and on Claude Models on Google Cloud (Anthropic managed) don't create Compliance Access Keys or Admin API keys. To read the Compliance API Activity Feed, which lists your organization's activity events, or to call the Safety Cases API, you use what the platform already provides. On Claude Platform on AWS, that means the platform's base URL and credentials. On Claude Models on Google Cloud (Anthropic managed), it means the platform's credentials and its base URL without the workspace.